**Q: Quick design check before I build it. I'd like thinking off for speed, low effort for small talk, and a higher effort level only on the messages that are hard. Will the Claude API accept that?**

Expect a rejection. A per-message effort change is one that sets `output_config.effort` for a point partway through the conversation. When such a change sets a different level while thinking is off, the Claude API returns a 400 `invalid_request_error` stating that effort cannot change when thinking is disabled on this model. On Claude Sonnet 5.5, `"between_tools"` counts as thinking off for this rule.

You have two workable designs. One keeps thinking off and removes the per-message change, so a single effort level holds throughout. The other uses adaptive thinking, by omitting `thinking` or sending `{"type": "adaptive"}`, and keeps the change.